**Q: I have a photo on my laptop and want Claude to look at it from a Python script. How do I turn the file into something I can put in the request?**

Encode it as a base64 string, which is a text form of the file's bytes. Open the file in binary mode with `"rb"`, read the bytes, pass them to `base64.b64encode`, and call `.decode("utf-8")` to get a string. The Claude Cookbook notebook "Best practices for using vision with Claude" (May 8, 2024) wraps those steps in a helper:

```python
import base64

def get_base64_encoded_image(image_path):
    with open(image_path, "rb") as image_file:
        binary_data = image_file.read()
        base_64_encoded_data = base64.b64encode(binary_data)
        base64_string = base_64_encoded_data.decode("utf-8")
        return base64_string
```

The returned string goes into the `data` field of an image block's `source` when you call Claude with the Anthropic Python SDK.